A local MCP server limited to some operating systems still has effects on the systems where it never starts. In Claude Desktop on 3P it remains a managed server there, which makes Claude Code drop the MCP servers that users add. Its name stays unavailable to other entries, while its `toolPolicy` has no force there. This arises when a `stdio` entry in `managedMcpServers` has no `command` of its own and receives one only through `platformOverrides`. Older versions and some later ones drop such an entry.

```json
{
  "name": "linux-only-tools",
  "transport": "stdio",
  "platformOverrides": {
    "linux": { "command": "/opt/example/example-mcp" }
  }
}
```